**Containers are down on the Compose host that ran our Claude Enterprise MCP tunnel. I thought `docker compose down` cleans up everything. What else is on the machine?**

Two things need manual cleanup. One is the daily renewal: if this install has one on the host's schedule, remove it as part of stopping the stack.

The other is the stored credentials, which live in the install's `data/` directory. Delete them in the final step, after an Owner has archived the tunnel:

```bash
sudo rm -r /path/to/mcp-tunnel/data
```

Replace the placeholder with the real location and type the full path. A bare `data/` could hit a different directory that happens to share the name, and the full path protects against that.